At a bike shop, a parts agent reads supplier pages and checks stock through the shop's own inventory tool. Its developer allows five page retrievals and is puzzled when the third API request in a row is refused after only one.

The `max_uses` limit of Claude's web fetch tool counts per turn, and in the Messages API a turn can span several requests. A request continues the turn when it resumes after `pause_turn`, or when its last message holds only `tool_result` blocks, as when the inventory results go back. Four fetches in earlier requests therefore leave one under `"max_uses": 5`.

Earlier fetches aren't counted if Claude ran them from code execution through dynamic filtering, the code-based content filter in `web_fetch_20260209` and later. A turn resumed with a resumption token (Resumable Messages, in beta) is also different: the limit then applies to each request.